**Three requests, one of them billable to Acme**

An Acme employee uses your product and triggers a Claude API call. A developer on your team runs an evaluation. Your back end handles a task for a different customer. Acme may be charged only for the first, because only that usage was directed by Acme; the other two must not be billed to it. The Claude API can't check this distinction, so getting it right is your duty when you use Linked billing, a Claude Platform OAuth feature that is in beta.